**Uploading a first plugin without picking a container**

A pipeline can upload a new plugin to a Claude Enterprise organization with `POST /v1/organizations/plugins` and leave the marketplace (the container for plugins) unnamed. The Plugins API then places the plugin in a default, organization-owned marketplace with the `manual` source. No setup step is needed beforehand, since this marketplace comes into being the first time anything is uploaded to it. That default destination is the organization's library marketplace.